Projects in Claude Code are ongoing work that Claude coordinates across parallel cloud sessions. Claude does the coordinating, and the work is spread over cloud sessions that run in parallel. A project can also be the place where you create cloud scheduled tasks (formerly routines, in research preview in Claude Code), which are saved configurations that run automatically on a schedule, an API call, or a GitHub event.